# Worked example: one request through four Claude apps gateway upstreams

Suppose the ordered `upstreams` list in `gateway.yaml` has four entries. Entry A has a `groups` list that excludes the developer, entry B doesn't resolve the requested model, and C and D both do. The Claude apps gateway passes over A and B and sends the request to C, the first entry that fits.

**C returns `400`.** The gateway does not fail over. It moves on only for `5xx`, `429`, `401`, `403`, `404` (gateway v2.1.198 or later) or a timeout, and treats other `4xx` errors as attributable to the request. The developer receives C's response with status `400`.

**C returns `429`, then D returns `503`.** Every upstream tried has failed over, so the gateway picks the first applicable response from this order: the last `429`, the last `401` or `403`, the last `404`, the last `501`, and finally its own `502`. The developer sees C's `429`.

**C times out, then D returns `503`.** Only the last option applies: `502` with `all upstreams failed (3 attempted)`. The count includes skipped B and leaves out A, because its `groups` list excludes the developer.

Two responses would have stopped at C despite their status:

* A `429`, if C sets `forward_user_identity: true` and the request carried the developer's email.
* A `403` on gateway v2.1.348 or later, if C is Amazon Bedrock, the request carried a user profile ID, and the cause is not the gateway's AWS credentials or Bedrock IAM permissions. Check whether Anthropic has restricted or banned that user profile.